The `/matter-intake` skill in the litigation-legal plugin (anthropics/claude-for-legal) has a rule for matters without a legal hold. If no hold has been issued and the matter is active litigation, or litigation is reasonably anticipated, the skill tells Claude to flag the gap urgently. Claude is also to offer to run this command once intake completes, with `[slug]` replaced by the matter's short identifier:

```
/litigation-legal:legal-hold [slug] --issue
```